Schwab Advisor Services is a connector in the Claude marketplace, marked "For professional use only." It is meant for advisors who custody with Schwab Advisor Services, the Schwab offering that provides custody, trading and support services to independent investment advisors. Through the connector, those advisors can connect information from Schwab Advisor Center® to Claude. Access is read-only, and the listing's tagline reads "Less time searching. More time focused on your clients."